An AI-related investigation, a voluntary commitment or a consent order means that a regulator already knows a company by name. A government contract that calls for AI certifications is an example of a procurement requirement that may be pending. Anthropic's AI governance counsel plugin asks the user about both kinds of situation during setup and groups them as open regulatory matters. The skill that raises them is cold-start-interview, in the ai-governance-legal plugin of the claude-for-legal GitHub repository.